A student working through her first Swift course has added the Swift LSP plugin from the Claude marketplace. Now she wonders what it actually contains and what to say so that Claude uses it on her homework files.

Swift LSP includes one skill, named swift-lsp. The skill provides real-time Swift code intelligence via SourceKit-LSP, and it applies to .swift files. With it, Claude gets instant error detection, go-to-definition, find-references and type info. Those cover her usual questions: whether a line has an error, where a function is defined, where it is used, and what type a value has.

The skill responds to trigger phrases, and one of them is "swift lsp". She can include that phrase when she asks Claude about one of her .swift files.